**I have an Admin API key, so I assumed I could use it for anything under `/v1/organizations`. Will it let me disable a federation rule for a workspace?**

No. The Claude API's Remove Federation Rule Workspace endpoint, `DELETE /v1/organizations/federation_rules/{federation_rule_id}/workspaces/{workspace_id}`, does not accept Admin API keys. The credential it requires is an OAuth access token that carries the `org:admin` scope.

There are two ways to get such a token: log in with `ant auth login --scope org:admin`, or obtain it through a workload identity federation rule. Once you have it, send it as the Bearer value in the `Authorization` header where you had planned to use the Admin API key.